**Q: How do I verify the write block in Claude Code is actually active?**

Try a write that should fail. With `permissions.blockWritesOutsideWorkingDirectories` set to `true` (Claude Code v2.1.314 or later), tell Claude to create a file outside your working directories using the Write tool. `~/block-test.txt` is a good target, provided your home directory isn't itself a working directory.

When the block is working, Claude Code refuses the call, and the refusal states that the setting blocks writes outside the working directories. Ask for the Write tool by name: the key governs `Write`, `Edit`, and `NotebookEdit`, and it places no limit on shell commands, so a shell write wouldn't test it.